Slicing a large model at a 3D print shop takes a long time, and the shop's ordering assistant sits idle meanwhile. When the slice finally completes, the next request finds that nothing is cached anymore.

The assistant uses async tools on the Claude Messages API. It answered the slicing call with `status: "running"`, Claude called the wait tool, and the app held that call until the work ended. No request is open during such a wait, and a wait that outlasts the prompt cache's lifetime loses the cache.

To keep it, send the previous request again before the cache expires, meaning the request that Claude answered with the wait call, with this one setting changed:

```json
"max_tokens": 0
```

Some requests can't use `max_tokens: 0`, so confirm that yours can before relying on this.